Timing varies when an old install leaves an MCP tunnel in Claude Enterprise during a certificate option change: early, or after the replacement passes its tool call test. The method is the same both times. Work with the old install's name and directory, not the replacement's. An Owner revokes the old certificate authority (CA) only when nothing else relies on it, and otherwise leaves it. Together these actions make up removing the first install.